`/claude-api cost-optimize` starts an ordered workflow, run through the claude-api skill, for lowering the cost per completed task of a Claude API project. It covers request shape, caching, loop structure, output, batching, effort and model. Step 0 establishes the scope, the quality bar and the baseline. Step 3 is the validation loop, which makes a savings number true for the project. Step 4 closes with two deliverables, the cost profile and the changes. The steps are executed in order.